A client who used to work in finance emails his advisor asking for the multiple on invested capital for each private fund. The platform shows a different multiple, and the advisor wonders whether it is close enough to stand in.

Under the `/alts-brief` skill in Anthropic's Claude for Financial Advisors plugin, it is not. The skill observes that MOIC (multiple on invested capital) and TWR (time-weighted return) are commonly asked for and commonly absent, and it tells Claude to say so rather than offer TVPI (total value to paid-in) in their place. Any metric that the platform answered without is marked "not available". Claude does not guess it, show a dash that implies zero, or substitute another metric. A metric that an error kept from the read is handled differently: it is marked pending.